Why might a follow-up call miss a cached prefix only a minute or two after the previous Claude API answer finished? The clock was already running while that answer was being generated. With 4 minutes spent streaming, roughly 1 minute remains once the response completes. The count runs from the start of whichever request wrote or read the entry, and reusing the content renews it at no additional cost. This is how the default 5-minute lifetime of prompt caching works.